A paralegal at a small firm spends afternoons condensing long documents and wonders whether a language model could pull several of them together into one account. She asks a developer friend where to find a worked example, and he points her to the summarization guide in Anthropic's claude-cookbooks repository on GitHub, under `capabilities/summarization`. The guide explores Claude's ability to summarize and synthesize information from multiple sources using various techniques.

It has three parts. `guide.ipynb` is the main tutorial notebook and the natural place to begin reading. The `data/` folder holds data files for examples and testing. The `evaluation/` folder contains evaluation scripts that use Promptfoo, the tool that runs the tests, and its instructions are in `evaluation/README.md`.